**Q: Can I set the region and workspace in code instead of env vars on Claude Platform on AWS? We use several languages.**

Yes. The SDK client (`AnthropicAWS` in Python, in beta) reads `AWS_REGION` and `ANTHROPIC_AWS_WORKSPACE_ID` from the environment, and you can override either one when you create it:

| Language | Region | Workspace |
| --- | --- | --- |
| Python | `aws_region` | `workspace_id` |
| TypeScript, PHP | `awsRegion` | `workspaceId` |
| Go | `AWSRegion` | `WorkspaceID` |
| Java | `.region()` | `.workspaceId()` |
| C# | `AwsClientOptions.AwsRegion` | `AwsClientOptions.WorkspaceId` |
| Rust | `.region()` | `.workspace_id()` |

If no workspace ID turns up, the client fails with an error. The same happens when it needs a region and can't find one.